AI Fluency for Scientists (beta), a Claude Academy course, is written for working scientists in the life sciences. Its audience covers three kinds of researcher: bench, computational and clinical. The course asks for no AI experience, so a life scientist who has never worked with an AI tool can begin it without prior study of the subject.